Two dependencies at matching versions are the starting point for Java access to Claude Platform on AWS: `anthropic-java` and `com.anthropic:anthropic-java-aws`. Once both are in the build and `AWS_REGION` and `ANTHROPIC_AWS_WORKSPACE_ID` are set (neither has a fallback), the client is built with a backend created from the environment:

```java
import com.anthropic.aws.backends.AwsBackend;

AnthropicOkHttpClient.builder()
    .backend(AwsBackend.fromEnv())
    .build()
```

The piece that makes this an AWS-routed client is `AwsBackend.fromEnv()`.